Say where a tool's text came from before handing it to Claude. With async tools on the Claude Messages API, a result for the `api` package might open with "Output of the tests of api:". The line marks what follows as output, which is untrusted, and identifying the work can help Claude distinguish one call from another. Angle brackets in the output should be escaped as well, including when an error message quotes it. In Python, two chained `replace` calls do the escaping:

```python
escaped = output.replace("<", "&lt;").replace(">", "&gt;")
content = "Output of the tests of api:\n" + escaped
```